Wen has a database migration that will take most of the evening. Her usual trick is to leave the laptop open on the kitchen table with sleep disabled and hope nobody closes the lid.

A cloud session in the Code tab of the Claude Desktop app removes the need for that. Cloud sessions run on Anthropic-managed infrastructure by default, and they carry on after the app is closed or the computer is shut down. They suit large refactors, test suites, migrations, and other long-running tasks.

The choice is made when starting the session. Wen opens the environment selector, the control that decides where Claude runs, and picks an environment listed under **Cloud**. She then sends the migration request and turns off her laptop while Claude Code keeps working.